# Four signals about an EFS bucket on Amazon S3, and the blind spot of each

An organization that stores Enterprise Frontier Safeguards (EFS, in beta) data in its own Amazon S3 bucket can learn about that bucket's condition in four ways.

**1. The Claude Console status.** Anthropic checks a bucket before a workspace first uses it, then once a day while a workspace uses it or while it shows as **Draining** (used before, unused now). When a daily check is inconclusive, the status and the last-checked time stay put, even for a bucket that has stopped working. A pass has limits too: the daily check can succeed while the bucket's IAM roles for Transcripts and Safety Cases fail.

**2. The Admin API health fields.** When `status.type` is `available`, `active`, or `draining`, the `status` object carries `healthy`, the outcome of the latest check, and `last_checked_at`, the time it ran. Three events write them: activation, passing Anthropic's check before the bucket is attached as `safeguards_storage`, and, on Claude Platform, a daily check that reaches a result. A day with no result writes nothing, so a broken bucket can keep reporting `healthy` as `true`.

**3. Email.** After a failed check, Anthropic usually writes to the organization's members who can manage encryption keys. On Claude Platform on AWS and Claude Models on Google Cloud (Anthropic managed), the usual recipient is the person who completed the organization's setup. An inconclusive check is not a failed one, and "usually" is not a guarantee.

**4. New objects in the bucket.** Watching for new objects under `slab/` or `safeguards-data/slab/` while sending requests is the dependable way to notice a failure. It tells you something only while requests are being sent, since that is when new objects are expected.